A miniprotein panel made of 30 nearly identical bundles points to selection that ranked on score alone. Clustering candidates by backbone shape, limiting how many come from each cluster and having Claude report the count of distinct clusters is the recommended correction. A second symptom, two predictors disagreeing on most candidates, is common between single-sequence and alignment-based programs; only designs accepted by both in the designed pose should be retained, with the rate of disagreement reported. The Binder Gauntlet guide in anthropics/life-sciences gives both remedies and leaves the final decision to the held-out check.